Suppose you want an OpenTelemetry collector to get spans from the whole organization in the Claude API except one workspace. You list that workspace and choose `type: "exclude"`. To cover just a chosen few, you list them under `type: "include"`. To cover everything with no list at all, you use `type: "all"`, which doesn't take `workspace_ids`. These three shapes are the options for the `workspaces` parameter of `POST /v1/organizations/telemetry_destinations`.

```json
{
  "workspaces": {
    "type": "exclude",
    "workspace_ids": ["wrkspc_..."]
  }
}
```